# The cloud identity of the self-hosted Agent Proxy

The self-hosted Agent Proxy for Claude Code can have a cloud identity, and sessions can make cloud calls as that identity. Four environment variables, read at startup, deal with credentials, metadata services and the calls that sessions may make.

On Google Cloud, two variables apply. `GCE_METADATA_HOST` holds the metadata server's IP address, `169.254.169.254` by default. A port may follow the address, and an IPv6 address goes in brackets. `GOOGLE_APPLICATION_CREDENTIALS`, which has no default, is the path of a credential file that supplies the proxy's Google Cloud identity in place of the metadata server.

On AWS, `AWS_EC2_METADATA_SERVICE_ENDPOINT` is for an instance metadata service that has been moved. It has no default, and its value is a URL that starts with `http://` or `https://` and has an IP address as its host.

The two metadata variables differ in form, an address for Google Cloud and a URL for AWS, but they share two rules. Both refuse a host name, and the proxy sends no session traffic to either address.

What sessions can do with the identity is narrowed by `SELF_HOSTED_AGENT_PROXY_BLOCK_DANGEROUS_CLOUD_CALLS`. It is unset by default. Its value names the types of call to refuse when sessions make them as the proxy's cloud identity: any of `secrets`, `credentials`, `compute`, `storage` and `read-only` joined by commas, or `all`.

```bash
SELF_HOSTED_AGENT_PROXY_BLOCK_DANGEROUS_CLOUD_CALLS=secrets,credentials,compute
```

The refusal is best-effort. It can also reach beyond the proxy's identity: with `storage` or `all`, copies in S3 and Cloud Storage that use other credentials can be refused as well.